Three teammates want to clear Claude Code's stored data for a retired repository, each in a different way. Ana wants to look first, Kofi is writing a cleanup script, and Lena wants to decide piece by piece. The `claude purge` command has a flag for each.

Ana previews with `--dry-run`, which lists every matching item and why it is included, and deletes nothing:

```bash
claude purge ~/work/my-repo --dry-run
```

Kofi's script can't answer a prompt, so he adds `--yes` to skip the confirmation:

```bash
claude purge ~/work/my-repo --yes
```

Lena passes `-i` to step through the deletion plan one item at a time:

```bash
claude purge ~/work/my-repo -i
```

Without these flags, the command prints the plan and asks a single confirmation, warning that the deletion can't be undone.